**Tracing one session's data through a Docker Compose restore**

Suppose a backup of self-hosted Claude Managed Agents was taken on Monday, a client created a session on Tuesday, and the operator restores Monday's backup on Wednesday with Docker Compose. The Tuesday session left two kinds of data: files in its `/workspace` directory and records in the database. They disappear at different moments.

**The files go when the sandboxes start.** Once the server runs alone and its records are corrected, the operator starts any workers that were stopped and brings up the rest of the stack from the first terminal, not the one configured as a client:

```bash
docker compose up --build -d
```

Because the session is newer than the backup, this command deletes its `/workspace` files permanently. Having idle cleanup turned off does not save them. Anything worth keeping has to be copied out before the command runs.

**Clients wait for a test.** The operator starts a new session and asks the agent to run a command. If the command runs, clients can be started again. If it does not, they remain stopped during troubleshooting.

**The records go when the operator chooses.** Tuesday's database writes survive in a leftover database with the suffix `_upgraded`, which holds what clients wrote between backup and restore. Only when it is certain that those records are unneeded does the operator run this in the old Compose directory, which belongs to the release that the backup came from:

```bash
docker compose exec -T postgres sh -c 'psql -U "$POSTGRES_USER" -d postgres -c "DROP DATABASE ${POSTGRES_DB}_upgraded"'
```

That deletion is final. The same command with `${POSTGRES_DB}_restored` removes the temporary database after a backup test.